Why does everyday work slip into direct messages even after sensitive material has been walled off? Mainly because people are uncomfortable being seen mid-process, not because they want secrecy. The remedy is for people to feel confident posting rough drafts and half-formed questions openly and to trust coworkers to meet them in good faith. Anthropic's article "Turning conversation into knowledge: how Slack builds human-agent teams" frames this as letting psychological safety set the boundary, and quotes Jaime DeLanghe's phrase "you gain trust by giving trust."